Gareth is comparing results from Claude Code with his own direct API requests, which name no effort level. He wants Claude Code to stop choosing a level for him so the API's own default is what applies.

Effort level is the setting that trades token spend against capability, and Claude Code can be told to send none. On a model that supports effort, the API's default then takes the place of Claude Code's default. Gareth exports an environment variable and starts `claude` from that same shell:

```bash
export CLAUDE_CODE_EFFORT_LEVEL=auto
claude
```

The value `unset` works just as well, since `auto` and `unset` do the same thing.

While no level is sent, neither the session header nor the footer displays one. An effort cap can cause a level to be sent anyway, so he confirms with `/effort status`, looking for `Effort level: auto`.